`configs` is an optional map on the Claude API computer toolset's `tools` entry. The toolset, `computer_toolset_20260801`, bundles 17 member tools, the individual desktop actions Claude can call, and all of them start enabled, `zoom` included. The map is keyed by member name and turns members off. This entry disables `zoom`:

```json
{
  "type": "computer_toolset_20260801",
  "configs": {"zoom": {"enabled": false}}
}
```